A platform engineer named Tomasz is writing a thin internal HTTP wrapper that his colleagues will call whenever they send a document to Anthropic. He has to decide which Anthropic-specific headers the wrapper should let callers set, and what type each argument takes.

His wrapper targets Upload File, `POST /v1/files`, one of the beta Files methods of the Claude API. That endpoint accepts three headers, and each is optional:

- `anthropic-version` takes a string, for example `2026-10-21`.
- `anthropic-beta` takes an array of `AnthropicBeta` values.
- `anthropic-workspace-id` takes a string.

Tomasz therefore gives his function two optional string arguments and one optional list argument. The list belongs to `anthropic-beta`, the only one of the three that is an array. When a caller leaves an argument out, the wrapper omits that header.